`IMeetingAANController` covers Advanced Audio Networking, according to the singleton hierarchy guide in the Zoom plugin's Meeting SDK Windows skill, and is obtained with `GetMeetingAANController()`. The same guide says `IMeetingRemoteSupportController` (`GetMeetingRemoteSupportController()`) covers remote support features and `IMeetingProductionStudioController` (`GetMeetingProductionStudioController()`) covers production studio and broadcast features. It describes all three Zoom Meeting SDK controllers as Windows-only.